**Last synced status after creating a GitHub marketplace**

**Last synced** is a field on an organization plugin marketplace's page on claude.ai. Once you select **Create** in the **Sync from GitHub** dialog, that page opens and the field reads **Syncing...** until the first sync finishes. The dialog may instead report **The Claude GitHub App is not installed on** the repository. In that case, go to GitHub, grant the Claude GitHub App access to the repository, and try again.